January 2027 is the planned general availability date for a Claude Compliance API integration that turns Claude Enterprise chats, Claude Code sessions, and Cowork sessions into an AI inventory. From that inventory, compliance teams can track how Claude is used and generate audit-ready reports measured against their own policies and controls. The integration belongs to Vanta's AI Governance product, and its beta is limited to select customers of that product on Claude Enterprise.